**Checking my reading of the schema: the workspace ID under `sources.environment_id.slack_workspace` starts with `slws_`, so it isn't the `T…` value I pass into the data source. Have I got that right?**

You have. In the `anthropic_beta_claude_tag_slack_channels` data source of the Anthropic Terraform provider (public beta), the `slack_workspace` member of `items.sources.environment_id` has a read-only string `slack_workspace_id`, the workspace's identifier, and it begins with `slws_`. The `slack_workspace` member of `items.sources.guest_policy` has the same string with the same prefix. Both sit within `items.sources`, which names the settings level behind each channel setting. The required top-level argument is also called `slack_workspace_id`, but it takes Slack's identifier for the workspace, which starts with `T`, such as `T0123ABCD`.